**Troubleshooting: a Managed Agents session shows `budget: None`**

*Applies to:* Claude Managed Agents sessions with a session budget (an enforced cap on token cost at public list prices), Python SDK `anthropic>=0.121.0`, beta header `managed-agents-2026-04-01`.

**Symptom.** A session that was created with a cap now has a `budget` field that reads `None`.

**What to check.** Look for a `sessions.update` call that passed `budget=None`, perhaps through a variable that was left unset. That value is an explicit instruction to remove the cap. Updates that leave out the `budget` argument are not the cause, because an absent `budget` keeps the current cap in place.

**Can the cap be restored?** No. Budgets attach only at creation, and a session without one cannot acquire one afterward, so removal is final for that session. Work that must run under a cap needs a new session created with a budget.

**Retiring the uncapped session.** The Claude Cookbook notebook on session budgets, published July 23, 2026, ends with a cleanup order that fits here: wait for the session to be idle, archive the session, then archive its environment. The notebook waits with a `wait_for_idle_status` helper imported from `utilities`. Below, `session` is the uncapped session and `env` is its environment.

```python
import anthropic
from utilities import wait_for_idle_status

client = anthropic.Anthropic()
BETAS = ["managed-agents-2026-04-01"]

wait_for_idle_status(client, session.id)
client.beta.sessions.archive(session.id, betas=BETAS)
client.beta.environments.archive(env.id, betas=BETAS)
```

**Prevention.** Omit `budget` from any update that should not touch the cap, and pass `None` only when permanent removal is the intent. To give a session more room, send a higher `max_list_cost`, which can be lowered again later as long as it stays above the list cost already consumed.